**Organization settings > Data and privacy** holds the switches that govern sharing a Claude Science chat in which Claude ran code, on Team and Enterprise plans. Three must all be on: **Share chats**, **Share chats that use connectors**, and **Share cloud sessions**. The connector setting is required even when the chat used no connector. A fourth switch, **Share chats externally**, is off by default and must also be on to share a chat outside the organization.